Safe testing and scoped access are handled by different features in one payroll integration for Claude. Testing has its own sandbox endpoint, separate from the main one. Scoping comes from a read-only mode together with filtering by toolset, a toolset being a group of the server's tools. These features belong to the Check server, as described in its Claude marketplace listing.